**Undoing an earlier rule without editing history (Claude Messages API)**

*At turn 5 I sent a `role: "system"` message telling Claude to answer in bullet points. At turn 30 I want paragraphs. Must I go back and delete the old one? My top-level `system` prompt also asks for bullets.*

No deletion is needed. Append a new system message to `messages` asking for paragraphs. On models that support mid-conversation system messages, such as `claude-opus-5-6`, conflicts resolve in two steps. Among system messages in the array, the later one overrides the earlier one, so turn 30 beats turn 5. A mid-conversation system message also outranks the top-level `system` field, though only for the turns that come after it. Your paragraph instruction therefore overrides both bullet-point rules from turn 30 onward.